A freelance developer, Tomasz, has push rights to private repositories belonging to four different clients. He wants Claude to fix bugs in them remotely, yet getting each client's GitHub organization to approve an app installation would take weeks.

The `/web-setup` command in the Claude Code CLI avoids that. When Tomasz confirms its prompt, Claude Code sends his GitHub CLI (`gh`) token to Anthropic, where it is stored encrypted with his claude.ai account. His Claude Code cloud sessions, which run on cloud infrastructure, use that token for GitHub access until it expires or he removes it.

Any cloud session Tomasz starts himself can then reach every repository the token can reach, and the Claude GitHub App is not needed for those. On Team and Enterprise plans, `/web-setup` requires an Owner to turn on Quick setup first.